"It's the same four questions every week. Can't I just forward these without reading them?" asks a general counsel at a regional retailer, short on time before a board meeting.

The `/oc-status` skill in the litigation-legal plugin of Anthropic's claude-for-legal repository says no. The skill drafts weekly status emails to outside counsel, and it tells Claude to close each markdown draft with a note called the send gate, which warns:

> Do not send unreviewed — even routine weekly check-ins can surface theory, strategy, or concessions the sender didn't mean to put in writing.

The drafts draw on each matter's `matter.md` and `history.md` files, including open questions that need outside counsel's input, so the content varies by matter even when the skeleton stays the same. She reads each draft, removes the send gate note, and then sends the email herself.